**I tested my self-hosted Agent Proxy from a machine that isn't a runner and curl failed with error 60. That means it's blocked, yes?**

No. Error `(60)` is a certificate error, which shows that the connection reached the listener, so the machine isn't blocked. A listener that is closed to outsiders makes curl fail with `(28)` or `(7)`.

To run the check properly for the self-hosted Agent Proxy (public beta), pick a machine inside the proxy's private network but outside the address range of your Claude Code runners, and connect by IP address:

```bash
curl --noproxy '*' -sS --connect-timeout 5 https://<proxy-ip>:8443
```

Then run it a second time against the VM's IPv6 address, written in brackets.